**I assumed `startShareScreen()` in the Zoom Video SDK for Web is also how you display somebody else's shared screen. Is it?**

It isn't. `stream.startShareScreen(canvas)` starts your own share, and `stream.stopShareScreen()` ends it. Viewing another participant's share uses a different pair, `startShareView()` and `stopShareView()`, driven by the `active-share-change` event. When `payload.state` is `'Active'`, start the view for `payload.userId`; otherwise stop it. The video-sdk/web skill of the partner-built Zoom plugin in Anthropic's knowledge-work-plugins repository gives both sides, where `stream` is the media stream from `client.getMediaStream()`:

```javascript
// Start sharing
await stream.startShareScreen(canvas);

// Stop sharing
await stream.stopShareScreen();

// Receive share
client.on('active-share-change', async (payload) => {
  if (payload.state === 'Active') {
    await stream.startShareView(canvas, payload.userId);
  } else {
    await stream.stopShareView();
  }
});
```